At a manufacturing company, an IT administrator named Dele handles staff sign-in through Okta. An engineering group wants to run a server that gives an AI assistant access to parts data, and Dele asks whether it can hook into the company's existing login system or will need custom patches.

The relevant change is hardened authorization in the fifth spec release of the Model Context Protocol (MCP). Anthropic's Claude changelog, in its entry of July 28, 2026, says that MCP authorization now aligns with production OAuth 2.0 and OIDC deployments. Because of that alignment, the changelog states, MCP servers connect to enterprise identity systems such as Entra or Okta "without workarounds." Okta is one of the two systems named as examples, so Dele's setup is the kind that the release covers. A colleague at a firm running Entra would get the same answer.